A backend developer spent a day having Claude Code strip out a legacy module, then threw away a prototype it had written earlier. He expects his team's line count in the Claude Console to drop, yet it went up.

The definition of **Lines of code accepted** explains this. In the Claude Code dashboard for API customers at platform.claude.com/claude-code, the metric totals the lines that Claude Code's Edit and Write tools added or removed in accepted edits. Removals made by those tools count just as additions do, so edits that stripped out legacy code raised the number. Lines deleted later don't reduce the total, so the discarded prototype stays counted. Suggestions that he rejected are excluded.